Millions of advertisements can be managed efficiently at the same time on one adtech platform, and its co-founder attributes this to the processing speed of Claude, which supplies the platform's central reasoning. The platform belongs to Advolve, and the claim comes from João Sobreira. He also described the Claude integration as straightforward. Anthropic's customer story reports both statements without naming the Claude model that Advolve used.